A chief of staff at a private equity fund assembles the packet for Monday's partner meeting. The partners want something brief on each new opportunity, and nobody will read a full sale document before the meeting.

The `deal-screening` skill in Anthropic's GitHub repository anthropics/financial-services ends with a deliverable of that size. Its final output is a one-page screening memo, described as "suitable for sharing with partners or an IC quick screen". IC stands for investment committee.

The memo is the fourth and last step of the skill's workflow. It comes after Claude is told to extract the deal facts, screen them against the fund's investment criteria, and write a quick assessment with a verdict. The repository stages every output for human sign-off, so the chief of staff has someone on the deal team check each memo before it goes into the packet.